**I have the cookbook harness working on DeepSearchQA. I assume BrowseComp means rewriting the agent with different tools?**

It doesn't. In the Claude Cookbook's agentic search harness for the Messages API, the tools, the betas and the `sample()` loop (the Python function that runs the agent on one question) all stay as they are. The benchmarks differ in the shape of their answers. DeepSearchQA answers are set-valued, so they are scored with an F1 grader that checks for found and extra items. A BrowseComp question has a single answer, in the style of "Which 1995 film…", so the one harness change is a grader suited to single answers. You load the BrowseComp questions and swap `grade_response` for `grade_browsecomp`. A strict reproduction also needs the effort tier and compaction trigger from the model card.